Managing clients, products, and quotes in a Qonto business account from Claude is backed by a set of named tools. For clients there are `create_client`, `get_client`, and `delete_client`; for products there is `create_product`; and for quotes there are `create_quote` and `delete_quote`. These tools belong to Qonto MCP, the connection offered by the Qonto plugin in the Claude marketplace.